Creating a history of present illness for a complex oncology referral at Banner Health meant reading through patient notes that included lab results, imaging reports, treatment histories and consultation notes. In extreme cases, a single referral could arrive with 100, 200 or 300 pages of documents. That estimate comes from Dr. Gary Walker, who is Chief of the Division of Radiation Oncology at Banner MD Anderson Cancer Center and is quoted in Anthropic's Banner Health case study.